Pressing Enter when Claude Desktop asks to fetch a website always grants one-time access ("Allow once"), whichever option the dialog treats as its default. The distinction matters because release v1.21459.0, dated 2026-07-14, made "Allow all for this website" the default choice wherever that grant is offered, and kept "Allow once" as the default elsewhere. The dialog in question is the web-fetch permission prompt.